Farid works from home and gets up often to look after his toddler. He wants to begin a refactor at the keyboard as usual, answer Claude Code from his phone while in the kitchen, and then sit down and keep typing in the same conversation.

The interactive form of Claude Code's Remote Control suits him. The `--remote-control` flag, or `--rc` for short, starts a normal interactive session with Remote Control enabled:

```bash
claude --remote-control
```

He can type messages locally while the session is also available remotely at claude.ai/code or in the Claude app. An optional name labels the session:

```bash
claude --remote-control "My Project"
```

He must be signed in through claude.ai on a Pro, Max, Ultra, Team, or Enterprise plan. Without an eligible login, this command starts an interactive session with Remote Control off.